**Q: Need a Claude Code hook for when cloud credentials fail to load. Which event and matcher?**

Use the `StopFailure` event with the matcher `cloud_credential_error`. That error type requires Claude Code v2.1.267 or later, or v2.1.317 or later for Azure credentials, so confirm your version first.

The `StopFailure` matcher filters on error type. Other values include `rate_limit`, `authentication_failed`, `oauth_org_not_allowed`, `account_on_hold`, `billing_error`, `invalid_request`, `model_not_found`, `server_error`, `max_output_tokens`, and `unknown`.

To catch several types, join them with `|`, as in `cloud_credential_error|authentication_failed`. This event doesn't accept a comma as a separator: a comma, space, or hyphen keeps the matcher on the regular-expression path.